Prospects for a restaurant booking tool keep repeating phrases that sound rehearsed, and the sales director suspects they come straight from a rival's website. He wants his team to recognize the rival's story when they hear it.

In Anthropic's marketing plugin, the competitive-brief skill gives a format for a battlecard, a one-page competitor reference for sales and marketing teams, and one of its sections is titled "Their Pitch." It records three things: how the competitor describes itself, its primary tagline and its top 3 claimed differentiators.

The word "claimed" sets the scope. This part of the card captures what the rival says about itself, while assessment belongs to the separate Strengths and Weaknesses sections. The director would fill it with the rival's self-description, tagline and three leading claims, so that reps know the pitch their prospects may already have heard.